A bike repair shop's chat helper lets the Claude API hold the conversation, using message threads, the beta feature in which later requests send only new messages. A customer leaves to inspect his chain, returns after a while, and his next question fails with a 404 error.

The developer should look at `error.details.error_code`. A value of `thread_not_found` calls for a specific recovery: send the full conversation again and start a new thread.

That recovery works only if the application has the history. Threads are best-effort and short-lived, and an app should plan for one to expire 5 minutes after the last response that the API stored. For this reason, any application using message threads should keep its own copy of the conversation. The shop's helper saves every user and assistant message locally, so it can resend them all when this 404 arrives.